For Google Cloud (Anthropic managed), a request for a Managed Agents thread's events authenticates with an access token printed by `gcloud`, sent as `Authorization: Bearer $(gcloud auth application-default print-access-token)`. The usual session and thread path follows an `/invoke` prefix that names the project, the `global` location and the workspace: `https://claude.googleapis.com/v1/projects/$ANTHROPIC_GOOGLE_CLOUD_PROJECT/locations/global/workspaces/$ANTHROPIC_GOOGLE_CLOUD_WORKSPACE_ID/invoke/v1/sessions/$SESSION_ID/threads/$THREAD_ID/events`. The headers `anthropic-version: 2026-10-21` and `anthropic-beta: managed-agents-2026-04-01` go along with it. This is the Google Cloud form of the beta List Session Thread Events call.